**Q: Our agent's first drafts keep falling short of what we need. Is there a workflow pattern for that, and what does it cost?**

Anthropic's March 2026 article on agent workflow patterns points to the evaluator-optimizer workflow, which addresses first-draft quality that isn't good enough. One agent generates content, another evaluates it against specific criteria, and the generator refines based on that feedback. Anthropic lists technical documentation, customer communications, and code generation against specific standards as suitable uses. The structured feedback loops can generate better outputs, but the pattern multiplies token usage and adds iteration time. Anthropic advises adding such loops only when the quality improvement can be measured.